The head of software delivery at an insurer is preparing a budget request and wants evidence that AI helps with building and checking software. He would like separate numbers for the two activities from a large IT firm that used AI on its own work.

Anthropic's case study on Nomura Research Institute (NRI) reports such numbers. NRI, a Japanese consulting and IT solutions firm, applied AI in what the case study calls its internal production innovation. That effort achieved productivity improvements of up to 85% in testing processes and 40% in development processes. The case study says these results support NRI's continued AI expansion across Japanese businesses. In his request he should keep the words "up to" and note that the figures describe NRI's internal processes, separate from the 50% cut in review times delivered by NRI's Claude-powered document review system.